Fast mode added support for Claude Opus 4.7 on May 12, 2026, as a research preview. It delivered significantly faster output token generation at premium pricing. A request needed the `fast-mode-2026-02-01` beta header plus these two settings:

```json
{
  "model": "claude-opus-4-7",
  "speed": "fast"
}
```

Pricing, rate limits, and waitlist access were the same as for fast mode on Claude Opus 4.6.